Reasoning first and SQL second is the order that the Claude Cookbook's Text to SQL guide (September 23, 2024) requests from Claude, with the explanation in `<thought_process>` tags and the query in `<sql>` tags. The input is split by XML tags as well, one part for columns found by retrieval, one for worked examples, and one for the question. This mix of retrieval and few-shot chain-of-thought prompting is the guide's RAG (Retrieval Augmented Generation) prompt, outlined here:

```
<schema>...retrieved columns...</schema>
<examples>...worked examples...</examples>
<query>...the user's question...</query>
```